**Questions and answers about use-case-triage outcomes**

These answers describe the `use-case-triage` skill in the ai-governance-legal plugin of Anthropic's claude-for-legal repository, which has Claude classify proposed AI uses against a company's practice profile.

*My use case is new. What result will I get?*
When the profile's use case registry has no match, the skill defaults to CONDITIONAL pending an AI impact assessment (AIA). Claude shares a preliminary read on risk, points to the impact assessment as the next step, and says it will add the use case to the registry after classification is settled.

*The proposal only partly touches one of our red lines. Can triage let it through?*
No. Red lines are the profile's automatic no's, and Claude is told to report one immediately even if the trigger is partial or appears only on a charitable reading, without softening the outcome. A claim that the situation is different goes to legal sign-off, since it is not a triage call.

*Can a use case pass in one place and need more in another?*
The skill gives three examples. A use case approved under US law triggers an EU AI Act Article 27 FRIA if EU residents are affected. NYC LL144 requires a bias audit if AI is used for hiring decisions affecting NYC residents. Something low risk under the Australian AI Ethics Framework may be high-risk under the Colorado AI Act if Colorado residents are affected.

*I am not a lawyer. Why does my output omit an effective date?*
If the profile's Role is Non-lawyer, Claude swaps an uncertain date, phase-in, threshold or deadline for wording such as "effective date: confirm with counsel" and lists it in a closing section for your attorney. An inline `[verify]` tag would look like a firm date to someone unfamiliar with it.